# How to file a Slack thread as a ticket with Claude Tag

Use these steps when a Slack thread has agreed on a piece of work and an owner, and the remaining job is getting it into the issue tracker. Claude Tag is Claude in Slack, addressed as `@Claude`.

**1. See what the channel is connected to.** Claude Tag files tickets through an issue-tracking connection, for example Linear, Jira or Asana. Post this question in the channel to find out what is available:

```text
@Claude what can you access from this channel?
```

**2. Get a missing connection added.** If no issue tracker turns up in the answer, ask an admin, who can add a connection the channel lacks. The tracker matters only for filing. Drafting documents from a discussion needs no connection at all, because Claude Tag can work from Slack content alone.

**3. Ask in the thread where the work was discussed.** Claude reads the thread or channel where you post the message, so go to the discussion itself and send:

```text
@Claude file this thread as a ticket, assign it to the owner we discussed above, and post the link here.
```

The prompt gives three instructions: create the ticket from the thread, assign it to the owner the discussion named, and return the link.

**4. Stay in the thread for the result.** After reading the discussion, Claude posts progress updates in that thread, and what it produces arrives there as well.